Setup of the remote Microsoft 365 connector for Claude Desktop on 3P needs a Global Administrator or a Cloud Application Administrator in the organization's Microsoft Entra tenant. It runs in four steps:

1. Consent Anthropic's connector app into the tenant.
2. Register a desktop client app in the tenant for Claude Desktop to sign in as.
3. Send Anthropic the tenant ID and the client ID so they can be allowlisted.
4. Configure Claude Desktop with the connector's values.